On the Monday after an upgrade from 0.14.0, a sports analytics shop sees two different symptoms. Its injury-news agent can't start a session at all. Its match-preview agent runs fine but has stopped looking anything up online, and no error appears.

Both symptoms have one cause. In self-hosted Claude Managed Agents releases after 0.14.0, the web tools, `web_search` and `web_fetch`, are off by default. What an agent experiences depends on its definition:

- An agent that names either tool and leaves that tool on can't start sessions.
- Any other agent loses the tools with no error.

The remedy is to turn on web tools for the deployment. Anyone upgrading from 0.14.0 or earlier should check in advance whether agents use `web_search` or `web_fetch`, because the second case produces no error to catch in logs.